A drone-inspection scheduler stores every content block of Claude's streamed reply the moment the block closes, and it acts on any tool call inside. Since the team turned on Resumable Messages, which are in beta, the stored history sometimes holds a block that the final message doesn't contain.

When a Messages API request enables Resumable Messages, a `content_block_stop` event can have `incomplete: true`. That flag means the block isn't part of the final Message `content`. The scheduler's handler should check the flag at each `content_block_stop` before storing or using a block. For a flagged block, two rules apply: the code must not parse its tool input, and it must not wait for its thinking signature. Leaving flagged blocks out keeps the stored history in line with the final `content` array.